**Detecting sensitive data in Claude Enterprise conversations**

For Claude Enterprise, the Claude Compliance API exposes conversation content, including chats, uploaded files, and projects. Claude Platform customers receive activity feed events but not prompts or model responses. Several vendors inspect the Claude Enterprise content for sensitive data, and they differ in how they define a finding and what happens next.

Nightfall AI works from categories of data. In Claude Enterprise chats and file uploads it detects personally identifiable information (PII), protected health information (PHI), payment card data (PCI), secrets, and source code. The integration is monitor-only. Its outputs are admin alerts, notifications to end users, and an audit trail, handled in the same workflow as Nightfall's other SaaS connectors.

Lumia Security works from rules that the customer writes. An organization states its own policies in natural language, and Lumia analyzes Claude Enterprise conversations, files, and session transcripts against them. Findings cover sensitive-data exposure, risky behavior, and policy violations. This integration is in beta, with general availability planned for December 2026.

Noma Security emphasizes behavioral context. Its AI Detection and Response product, abbreviated AI-DR, gives security teams continuous visibility into Claude Enterprise usage and flags sensitive-data exposure, risky prompts, and policy violations with that context attached.

Palo Alto Networks lists four capabilities for its Compliance API integration. Organizations can understand what data is being shared with Claude, detect sensitive content and policy violations, identify threats and anomalous behavior, and guide users toward safer AI usage.